**I stored a project file's ID from the Claude Compliance API last week, and now it's not found. I thought file IDs were permanent?**

Not in every project. The `id` of a `ProjectFile`, the object that `GET /v1/compliance/apps/projects/{project_id}/attachments` returns for a binary file, is an opaque value. In a project whose `is_coordinated` is true, that ID starts with `claude_proj_file_`, and each save of the file gives it a new `id` and a new `created_at`. After a save, the old `id` is not found.

If your stored ID has the `claude_proj_file_` prefix, a save since last week would explain the result. List the project's attachments again to get the file's current ID.